The Claude Code Security Reviewer documentation recommends two process practices for custom false positive filtering instructions, the text file of criteria that the GitHub Action uses to filter out findings that are not real vulnerabilities. Under "Version control", it advises tracking changes to the instructions alongside the code. Under "Team review", it advises having the security team review and approve them. The action is published at anthropics/claude-code-security-review.